**Two Code tab prompts that Claude Code settings don't change**

In a local session of Claude Desktop's Code tab, the warning on plugin installation appears without an administrator's custom text, and the confirmation for Bypass permissions mode belongs to the Code tab itself. The Code tab replaces the terminal interface, so the related keys take effect in the terminal but don't alter these prompts. The omitted text is the value of `pluginTrustMessage`, and the key that can't skip the confirmation is `skipDangerousModePermissionPrompt`.